A curriculum coordinator in a small district wants a lesson on local community history for second graders and another on the same theme for tenth graders, and she worries that a planning tool will produce one lesson with easier words swapped in. Anthropic's `k12-lesson-plan-creation` skill, included with Claude for Teachers and published in the GitHub repository anthropics/k12-teacher-skills, addresses this in its social studies reference file. That file defines four grade bands: K–2, 3–5, 6–8 and 9–12. For each band it sets five things: how background knowledge is delivered, which kinds of sources students use, how analysis questions are handled, what the exit ticket (the closing check of learning) looks like, and how vocabulary is treated. The adjustments apply throughout the lesson. Her second graders would hear a read-aloud or join a class discussion, while her tenth graders would take notes from complex texts.